Claude Code monitoring uses OpenTelemetry, and an analytics dashboard is available as well. The Claude Academy AI-native SDLC playbook groups the two together as a single step among the controls a platform team sets up. In its approximate rollout order, that step comes after enterprise network configuration and before the Compliance API.